A solid default workflow for Claude Code, according to Anthropic's CLAUDE.md guide of November 25, 2025, addresses four questions before any changes are made. The workflow is written into CLAUDE.md, the context file that Claude loads at the start of each conversation. The questions are:

1. Is this a question about current state that requires investigation first?
2. Does this need a detailed plan before implementation?
3. What additional information is missing?
4. How will effectiveness be tested?